"What is 12 plus 9?" still gets a round of thinking from Claude Haiku 4.5 when a fixed budget is in the request, because thinking opens every assistant turn in that mode. The round may use only a small part of the budget, since Claude is free to stop well short of `budget_tokens`. That number is something to aim at and enforces no ceiling; `max_tokens` alone imposes a hard limit. This behavior belongs to extended thinking, a deprecated setting of the Claude Messages API.